**New admin here. Does Claude Code start sending telemetry to our backend automatically, and will our source code end up in it?**

No on the first point: OpenTelemetry export from Claude Code to your backend is opt-in and happens only after explicit configuration. It is also a different thing from Anthropic's own operational telemetry. On the second point, metrics and events leave out raw file contents and code snippets by default. That changes if someone sets a variable such as `OTEL_LOG_TOOL_DETAILS` or `OTEL_LOG_RAW_API_BODIES`, because events can then include them. Trace spans are a separate data path and need their own review. Tool content is not logged in spans by default, and `OTEL_LOG_TOOL_CONTENT=1` adds it.